Alert creation, filing requests, track creation and docket updates each have both a preview tool and an execute tool in the Bloomberg Law plugin for Claude. For alerts, `BLAW__docket_preview_alert_creation` is matched by `BLAW__docket_execute_alert_creation`. Filing requests pair `BLAW__docket_preview_filing_request` with `BLAW__docket_execute_filing_request`. Tracks, which the plugin offers alongside alerts for monitoring matters, pair `BLAW__docket_preview_track_creation` with `BLAW__docket_execute_track_creation`. Docket updates pair `BLAW__docket_preview_update_dockets` with `BLAW__docket_execute_update_dockets`.